**Offline access: on or off**

**Offline access** is the OAuth app setting that lets a Linked billing app (Claude Platform, beta) get refresh tokens. How your back end bills decides its value. Leave it off if you bill only with the operator service account's own credential. Turn it on if you bill with customers' own access tokens. You bill that way when code that you don't fully control, such as an agent in a sandbox, calls Claude for a customer, or when you want every billed request to use the customer's own access token.